**`--model` as a session pin in Claude Code on Amazon Bedrock**

`--model` is one way to start Claude Code on Amazon Bedrock on a specific Sonnet or Opus version. Doing so pins the matching alias to that version for the session and skips the startup check for the default being replaced.

```bash
claude --model us.anthropic.claude-sonnet-4-6
```

An alias that you already pinned keeps its version. Two kinds of value don't act as pins: a model alias such as `opus`, and a model ID that Claude Code doesn't recognize, such as an application inference profile ARN.